**Calling List Files on the Claude API with curl**

The List Files endpoint of the Claude API lives at `https://api.anthropic.com/v1/files` and answers `GET` requests with file metadata. A curl call sends two headers: `anthropic-version` set to `2026-10-21`, and `Authorization` with the API key as a bearer token, read here from the `ANTHROPIC_API_KEY` environment variable.

```bash
curl https://api.anthropic.com/v1/files \
    -H 'anthropic-version: 2026-10-21' \
    -H "Authorization: Bearer $ANTHROPIC_API_KEY"
```